The JFrog plugin listing for Claude Code suggests five example prompts, using placeholders such as package-name and repo-name:

- "Is it safe to upgrade to package-name version X.Y.Z?"
- "Show me curation audit events from the last 7 days"
- "Which build produced artifact-name in repo-name?"
- "Which MCP am I allowed to install?"
- "Provision a new project and create a local NPM repository for it."

These are typed in natural language after the plugin is installed and authenticated.